**`graph_cloud=us-gov-dod`**

`graph_cloud=us-gov-dod` is the setting that every DoD Microsoft 365 tenant must include when deploying Claude for Outlook. It can never be omitted, because DoD tenants share an authority host with GCC High. It is used along with `graph_client_id`, the client ID of the tenant's own Entra application. In the manifest, each URL that starts with `https://pivot.claude.ai/?m=` ends with:

```
&amp;graph_client_id=YOUR_CLIENT_ID&amp;graph_cloud=us-gov-dod
```